Forty resumes have arrived for a line cook job, and the restaurant owner asks Claude for the best five. His job post came with no scoring rubric, meaning no set of named criteria to measure applicants against. The hiring-screener skill in Anthropic's small-business plugin tells Claude to point this out before reading any resume and to offer to build one:

```
"Before I read any of these — there's no scoring rubric from the job post.
Ten minutes to build one and every score afterward is defensible. Want to
do that now?"
```

The skill counts screening without a rubric as a failure mode. Scoring then runs on impressions, which is where bias lives, and there is nothing to show the owner or a candidate who asks why. A claim such as "Here are the 5 strongest" cannot be checked by anyone, including the model that wrote it.